An internal-tools developer connected his agent to an issue tracker, a database and a chat system, each through an MCP server. Now a large share of the context is used before the agent has done anything.

The setting to check in the Claude Agent SDK is MCP tool search. By default it defers MCP tool schemas, the definitions that describe each tool, and loads them on demand. When tool search is off, or has fallen back to upfront loading, each MCP server adds all of its tool schemas to every request. A few servers with many tools can then consume significant context before any work begins.

He should confirm whether tool search is off in his setup or whether his configuration is one where the fallback applies. In either of those cases, each added server contributes its whole tool list to every request.